**Q: What fields does each web search hit have in the Claude Messages API beta?**

Four, in addition to its `type`. When a beta `POST /v1/messages` response includes a `web_search_tool_result` block whose `content` is an array, every item in that array is a `web_search_result` block with `url`, `title`, `encrypted_content` and `page_age`. The first three are strings. `page_age` is the only nullable one: it is a string or null, so type it accordingly. With placeholder values, one hit looks like this:

```json
{
  "type": "web_search_result",
  "url": "https://example.com/article",
  "title": "Example article",
  "encrypted_content": "...",
  "page_age": null
}
```

These fields exist only on the array form. If `content` is a `web_search_tool_result_error` object, it has an `error_code` instead.